**Deferred tool calls block an SSH resume**

A session file that records a deferred tool call is refused by Claude Desktop when a user resumes that session on an SSH host. The refusal happens at the first message, which is when Claude Desktop rechecks the session's files. The user then sees these details: `Claude Code wasn't started, because this session's file on the host couldn't be checked, can be changed by another user, or holds a command that would run by itself.`